Before Python code branches on why a Claude API response stopped, it should finish any turn interrupted by the iteration limit on server-side tools. A bounded loop does this: leave as soon as the turn is no longer paused, otherwise append the content as an assistant message and call the API again. After five tries a `RuntimeError` ends the attempt. The condition tested throughout is `stop_reason == "pause_turn"`, and the code runs right after each request.

```python
for _ in range(5):  # at most five resumes
    if response.stop_reason != "pause_turn":
        break
    messages.append({"role": "assistant", "content": response.content})
    response = client.messages.create(
        model="claude-opus-5-6",
        max_tokens=16000,
        messages=messages,
        tools=tools,
    )
if response.stop_reason == "pause_turn":
    raise RuntimeError("turn is still paused")
```